**The `.env` file for a Zoom Team Chat API app**

The `.env` file for a user-level Zoom Team Chat API app holds four variables, as given in the Zoom plugin's team-chat environment setup guide (anthropics/knowledge-work-plugins). `ZOOM_CLIENT_ID` and `ZOOM_CLIENT_SECRET` carry the app credentials, `ZOOM_REDIRECT_URI` is the OAuth callback (shown here with the local development address), and `PORT` is set to 4000.

```bash
# .env file
ZOOM_CLIENT_ID=your_client_id_here
ZOOM_CLIENT_SECRET=your_client_secret_here
ZOOM_REDIRECT_URI=http://YOUR_DEV_HOST:4000/auth/callback

PORT=4000
```